# Decision Guide: Which Zoom App Type Does an RTMS Project Need?

Zoom Realtime Media Streams (RTMS) supplies live audio, video, transcript, chat and screen share in real time from meetings, webinars and Video SDK sessions. Where the media originates determines which app type to create. The guidance here follows the `zoom-rtms` skill in the partner-built Zoom plugin for Claude, published in `anthropics/knowledge-work-plugins`. Every path starts at marketplace.zoom.us with Develop, then Build App.

**If the media comes from meetings only,** create a General App and choose User-Managed. Turn on Enable Event Subscription, found under Features and then Access. Search for "rtms" to locate both the events and the scopes, and subscribe to `meeting.rtms_started` and `meeting.rtms_stopped`.

**If webinars are included as well,** the app type remains a User-Managed General App. Add `webinar.rtms_started` and `webinar.rtms_stopped` to the subscription; an app that does not use webinars leaves these two out.

**If the media comes from Video SDK sessions,** create a Video SDK App instead. The credentials change on this path: use the SDK Key and SDK Secret, not the OAuth Client ID and Secret. The events to add are `session.rtms_started` and `session.rtms_stopped`.

| Origin of media | App type | Event prefix |
|---|---|---|
| Meeting | General App, User-Managed | `meeting.` |
| Webinar | General App, User-Managed | `webinar.` |
| Video SDK session | Video SDK App | `session.` |

All three origins use the same pair of event suffixes, `rtms_started` and `rtms_stopped`.